# Decision guide: which URL and credentials for Add Session Resource?

Add Session Resource is the beta Claude API call that attaches an uploaded file to a Managed Agents session. It is always a `POST` whose path ends in `/v1/sessions/{session_id}/resources`, with `session_id` a string naming the target session. The platform you use decides the rest of the URL, the authentication and the place of the workspace ID.

**Calling api.anthropic.com directly.** Send the request to `https://api.anthropic.com/v1/sessions/$SESSION_ID/resources` with `Authorization: Bearer $ANTHROPIC_API_KEY`.

**Using Claude Platform on AWS.** The URL includes your region: `https://aws-external-anthropic.$AWS_REGION.api.aws/v1/sessions/$SESSION_ID/resources`. The curl example signs the request with `--aws-sigv4 "aws:amz:$AWS_REGION:aws-external-anthropic"` and `--user "$AWS_ACCESS_KEY_ID:$AWS_SECRET_ACCESS_KEY"`, and it adds the header `x-amz-security-token: $AWS_SESSION_TOKEN`. The workspace travels in a header, `anthropic-workspace-id: $ANTHROPIC_AWS_WORKSPACE_ID`.

**Using Google Cloud (Anthropic managed).** Both the project and the workspace are part of the path:

```
https://claude.googleapis.com/v1/projects/$ANTHROPIC_GOOGLE_CLOUD_PROJECT/locations/global/workspaces/$ANTHROPIC_GOOGLE_CLOUD_WORKSPACE_ID/invoke/v1/sessions/$SESSION_ID/resources
```

Here the bearer token comes from gcloud: `Authorization: Bearer $(gcloud auth application-default print-access-token)`.

**What stays the same.** All three examples send `anthropic-version: 2026-10-21`, `anthropic-beta: managed-agents-2026-04-01` and an identical JSON body with `file_id`, `type` and `mount_path`.

The endpoint defines three optional headers: `anthropic-version` and `anthropic-workspace-id` are strings, and `anthropic-beta` is an array of AnthropicBeta values. Of the three platform examples, only the AWS one sends `anthropic-workspace-id`.